Windsor.ai for CRM, a plugin in the Claude marketplace, has four skills that each focus on one customer relationship management (CRM) product and work through Windsor.ai. `gohighlevel` analyzes GoHighLevel CRM data, including contacts, opportunities, pipeline stages, deal value, appointments, campaigns and lead sources. `hubspot` analyzes HubSpot CRM and marketing data. The descriptions of `pipedrive` and `salesforce` go further: each of those skills both analyzes and updates its CRM.